# Code review: beta values in a Bedrock InvokeModel request for Claude Opus 5.5

A pull request ports an agent from the Claude API to Amazon Bedrock's InvokeModel API. It copies every beta value into the request body:

```json
{
  "anthropic_beta": [
    "mid-conversation-output-config-2026-07-01",
    "thinking-binding-controls-2026-08-01",
    "mid-conversation-tool-changes-2026-07-01",
    "task-budgets-2026-03-13"
  ]
}
```

**First value: keep.** It enables per-message `effort`, set in a system message's `output_config`, and the `anthropic_beta` array is the right place for it. InvokeModel supports it on Claude Opus 5.5, Opus 5.6, Sonnet 5.6, Fable 5.1, Fable 5.2 and Mythos 5.2. The Claude in Amazon Bedrock path has its own list: Claude Opus 5.5, Fable 5.1 and Mythos 5.1.

**Second value: keep.** It enables thinking block-binding controls (`thinking.block_binding` and `input_transformations`). InvokeModel reads it from the body field, whereas Claude in Amazon Bedrock and Vertex AI use the `anthropic-beta` header. The name is identical on the Claude API and Claude Platform on AWS, and Microsoft Foundry support is unconfirmed.

**Third value: remove.** This is the by-reference beta for mid-conversation tool changes, which the docs exclude from InvokeModel. Swapping in `inline-tools-2026-09-15` (by value or by reference) does not help, because it is listed for the Claude API, Claude Platform on AWS, Microsoft Foundry and Claude Models on Google Cloud (Anthropic managed), not Bedrock.

**Fourth value: remove.** Task budgets are a beta on the Claude API, Claude Platform on AWS, Vertex AI and Foundry. Bedrock does not support them.

```json
{
  "anthropic_beta": [
    "mid-conversation-output-config-2026-07-01",
    "thinking-binding-controls-2026-08-01"
  ]
}
```

**On the proposed later move to Converse:** the agent inserts system messages mid-conversation, and Bedrock's Converse API takes none. InvokeModel takes them on a reduced set of models, so avoid ARN-versioned models and older Mythos models.